**Q: Why not pull a longer ERP history than the export files cover? More data seems safer.**

The data-consolidate skill in Claude for Manufacturing avoids that on purpose. In Step 3, Pull connector data, Claude pulls the ERP (NetSuite or Infor M3) and any live CMMS connector, the maintenance system, scoped to the same date window as the file exports. The skill sorts every key that fails to match into one of eight mismatch classes, and pulling a wider window than the files cover creates Class 7 mismatches out of nothing. Keeping the connector pull and the files on one window avoids those artificial mismatches.